**Q: I just finished the setup interview for Anthropic's claude-for-legal privacy plugin, and it asked "Want to see what I can help with?" Why does it bother with that?**

The cold-start-interview skill in the privacy-legal plugin tells Claude to make this offer once it has written the practice profile, the file that records how your privacy team works. If you accept, Claude is to show a tailored, specific list of what the plugin does best instead of a generic template. The skill's stated reason is that a single offer solves two problems: the cold-start problem, where the user doesn't know what to do first, and the value-proposition problem, where the user doesn't know what the plugin can do. Claude is told to skip the step if you already named a concrete first task during the interview.